**What does the client code look like to start listening for an MCP event, read events and stop? Do I need separate code for webhooks versus polling?**

One loop covers every delivery mode. The example Python client SDK in the non-normative appendix of SEP-3415 (MCP Events Extension, created 2026-10-05) uses three steps on an `MCPClient` instance:

```python
sub = await client.subscribe(
    name="email.received",
    arguments={"from": "*@anthropic.com", "redact_pii": True},
)

async for event in sub:
    details = await client.call_tool("get_email", {"id": event.data["messageId"]})

await sub.cancel()
```

`client.subscribe` takes the event name and the subscription arguments. The `async for event in sub:` loop receives events whether they arrive by poll, push or webhook, and the payload is in `event.data`. Calling `await sub.cancel()` unsubscribes.